### My backoff loop never gets past one transcript page

**Q:** I call the Claude Compliance API to export a session transcript. One page keeps returning HTTP 400 with `transcript_page_read_limit_exceeded` in the body. I've retried with exponential backoff for an hour. How long until it clears?

**A:** It won't clear, so stop the loop. `transcript_page_read_limit_exceeded` is the value of `error.details.error_code` on a 400 response whose `error.type` is `invalid_request_error`. It means that this page of the session's transcript is too large to read, and the message itself says that retrying will not help. Resending an identical request gets you nowhere. If the failed request read newest first (`order=desc`), change approach and read the session oldest first, without `order` and `page`. If it was already oldest first, record the session as incomplete.